A webinar build that completes steps across several systems, such as Slack, Salesforce, HubSpot and Goldcast, is the example Anthropic's marketing team uses to show its fully automated campaign intake process. The process is a Claude Cowork workflow. Annabel Custer and Ian Chan take viewers through it in the Anthropic webinar "Claude for Marketing Ops and Analytics".